**Worked cost example for a Claude Mythos upgrade**

Take a workload of one million input tokens, one million output tokens, and a further one million tokens read from the prompt cache. On Claude Mythos 5.1 these cost $10, $50, and $0.25 USD, for $60.25 in total. At rates of $8, $40, and $0.20 USD per million, the same token counts come to $48.20. Cache read pricing varies by model, and these lower rates belong to Claude Mythos 5.2.